The `subscribe` and `listChanged` flags of the `resources` capability, part of `ServerCapabilities` in the Model Context Protocol (MCP) 2026-07-28 schema, can be declared independently. A server may set either one alone or both together.

Subscriptions to individual resource updates only:

```json
{ "resources": { "subscribe": true } }
```

Notifications of resource list changes only:

```json
{ "resources": { "listChanged": true } }
```

All resource notifications:

```json
{ "resources": { "subscribe": true, "listChanged": true } }
```